**Following a personal Claude account into an organization**

Moving a member's personal Claude account into an organization transfers its data, conversations, projects and files included. The Claude API's `GET /v1/compliance/activities` feed marks the beginning of that move as `account_migration_started`. A migration that finishes, leaving the data as part of the organization, is logged as `account_migration_completed`, while one that does not complete is logged as `account_migration_failed`. When a user deletes an account through self-service, the Compliance API activity type is `account_deleted`.